After tightening Claude Desktop's rules from the admin side without any device management tool, Gareth spot-checked his retail chain's head office. Most computers obeyed. One buyer could still use extensions, and so could an analyst whose app had not been updated in a long time.

Gareth used the Claude Desktop controls in Organization settings, which Enterprise plan owners can set in beta. Two conditions explain the exceptions. First, the settings follow the account, so they don't apply to a personal account, and the buyer was signed in with one. Second, they need Claude Desktop 4.29.0 or later, and the analyst's version was older. The analyst needs an update. To block personal accounts before anyone signs in, Gareth would set the `forceLoginOrgUUID` policy key through MDM.